**`/permissions` and `/add-dir` during a Claude Code turn**

`/permissions` is a Claude Code slash command that, as of version 2.1.234, can be opened while Claude is working. Rule changes made there apply to the rest of the current turn. The same release allowed this command mid-work:

```
/add-dir <path>
```

In the fullscreen TUI (terminal user interface), the dialogs for `/add-dir`, `/autocompact`, `/theme`, `/help`, `/config` and `/advisor` also open mid-turn.